Migration to AWS, a plugin in the Claude plugin marketplace on claude.com, structures a move from Google Cloud Platform (GCP) to Amazon Web Services (AWS) as a five-phase workflow. The phases run in this order: Discover, Clarify, Design, Estimate and Execute. Discover comes first and inventories the GCP resources, while Execute comes last and creates the implementation timeline.